Two requests reach Dana, an IT administrator at a consulting firm, on the same morning. The managing partner wants an overview of how the whole firm used Claude last month. A department head wants to see which individual colleagues were active on Tuesday.

The Claude API's organization analytics endpoints answer these with two different calls:

```
GET /v1/organizations/analytics/summaries
GET /v1/organizations/analytics/users
```

Get Activity Summaries, the first, returns organization-wide activity summaries for a date range, which fits the partner's month-long overview. List User Activity, the second, returns per-user activity for a given day, which fits the Tuesday question. The per-user endpoint uses cursor-based pagination, meaning that results arrive in pages and a cursor marks where the next page continues. Dana's script therefore has to work through the pages to cover everyone, and it looks at one day rather than a range.